**The `env` option in the TypeScript and Python Claude Agent SDK**

The `env` option supplies environment variables to the `claude` CLI subprocess that `query()` spawns, and it behaves differently in the two languages. In TypeScript it replaces the subprocess environment, so spread `...process.env` into it to retain inherited variables such as `PATH` and `ANTHROPIC_API_KEY`. In Python it is merged on top of the inherited environment.

```typescript
const options = {
  env: { ...process.env, CLAUDE_CODE_DISABLE_AUTO_MEMORY: "1" },
};
```

```python
from claude_agent_sdk import ClaudeAgentOptions

options = ClaudeAgentOptions(env={"CLAUDE_CODE_DISABLE_AUTO_MEMORY": "1"})
```